A finance team lead planning a training session would like to know which parts of the TRES Finance plugin for Claude Code his staff use most, and he asks whether the plugin reports such numbers. According to its README, it does not: the plugin collects "no usage telemetry". It does not track which skills a user invokes, which MCP tools are called, or the user's identity, and it sends no analytics events. He will have to ask his staff.

The README leaves room for change. Usage analytics may be reintroduced in a future release as an explicit opt-in. If that happens, the README says, it will be disclosed in the README itself and in the plugin description before it ships.